**Is a valid token enough to call the Tunnels API?**

A bearer token from Workload Identity Federation covers only one of three required headers on Claude Platform's `/v1/tunnels` API. An HTTP client that sets `Authorization` and nothing else is still missing the API version and the beta flag. The version is given as `anthropic-version: 2026-10-21`, and the beta flag as `anthropic-beta: mcp-tunnels-2026-06-22`. Both go on each call, reads included. MCP tunnels are in research preview on Claude Platform. Someone working with a Claude Enterprise tunnel should not copy this token or these headers, since that product supplies separate tunnel credentials.